A developer at a health plan has spotted a billing pattern that none of the existing claims checks catch, and she wants to add her own check. She is working in the fraud-detection skill of the healthcare plugin, in Anthropic's anthropics/healthcare GitHub repository. The skill's deterministic checks are called detectors, and its README counts 22 of them.

Adding one means dropping a single file into the scripts folder, named on the pattern `scripts/dNN-<slug>.js`. That file exports an object called `detector` with this shape:

```
detector = {id, tier, scheme, label, cat, needsJudgment, link?, run(claims, ctx)}
```

The question mark on `link` marks it as optional. The `run` function takes two arguments, `claims` and `ctx`. Once the file is in place, `registry.js` discovers it automatically, so she has no list of detectors to register it in.